**Holding Claude Code users on one plugin version**

Keeping users on a known release means choosing which ref, commit, or tag they receive. To fix a single plugin whose source is `github`, `url`, or `git-subdir`, put a branch or tag in `ref` or a commit in `sha` on its marketplace entry. To fix the whole catalog to a branch or tag, have users append it when adding the marketplace, as in `your-org/your-marketplace#stable`. For a plugin that others depend on, Claude Code resolves the dependency's version range against tags shaped `<plugin>--v<version>`.

```json
{ "name": "code-formatter", "source": { "source": "github", "repo": "your-org/code-formatter", "ref": "stable" } }
```